A tenant administrator has updated the install file for her company's Office AI assistant, but the Admin Center appears to be holding a cached copy. She wants to raise the version number or assign a fresh ID, and she hesitates in case hundreds of users lose their conversations.

Both moves are safe with Claude for M365. Bumping the manifest version keeps stored data intact, and so does issuing a new add-in ID to clear an Admin Center cache. The embedded browser in Office assigns storage by scheme, host, and port, and the add-in's ID, version, and display name play no part in that lookup.

While editing, she should leave the address in the `<SourceLocation>` URL alone. Serving the add-in from a different host or port than `https://pivot.claude.ai`, or over `http`, gives users a new, empty store.